**Runs for setting in PR Steward**

**Runs for** sets whose pull requests PR Steward works on. PR Steward is the Claude feature that pushes fixes to GitHub pull requests, and the setting sits under the **Steward** switch on the Claude Ship page in claude.ai's organization settings. Select **All eligible authors**, or select **Listed users only** and enter GitHub usernames. For repositories on a GitHub Enterprise Server instance, enter the username each person has on that instance. Enter both usernames for anyone who also opens pull requests in the organization's github.com repositories.